**Q: Does Outtake check web content before its investigator agent touches it?**

As of Anthropic's July 22, 2026 article, Outtake was scoring the level of trust at the exact point where the Recon Agent, its cyber investigator built on Claude, reaches out to the internet. The company was implementing a checkpoint that evaluates whatever the agent is about to touch. It asks three kinds of question: "Is this page an impersonation? Is it malware? Is it trying to prompt-inject the agent right now?" The article suggests this may be the armor agents need as they move through an increasingly adversarial internet.